# How to set up the Claude Code GitHub Action by hand

The Claude Code GitHub Action (`anthropics/claude-code-action`) runs Claude Code inside a repository's GitHub Actions workflows. Manual setup skips the `/install-github-app` command, which suits people who don't run Claude Code locally, who saw the command fail, or who want full control of the workflow files. You need admin access to the repository.

**Step 1: Install the Claude GitHub App.** Go to github.com/apps/claude and install the app to the repository. The action depends on three of the app's permissions, all at read and write level: Contents lets Claude modify repository files, Issues lets Claude respond to issues, and Pull requests lets Claude create PRs and push changes. The installation also grants permissions that other Claude features use.

**Step 2: Add one authentication secret.** Choose the secret that matches how you authenticate:

- `ANTHROPIC_API_KEY` holds a Claude API key from the Claude Console (platform.claude.com).
- `CLAUDE_CODE_OAUTH_TOKEN` holds an OAuth token that authenticates with your Claude subscription.

**Step 3: Copy the workflow file.** Take `examples/claude.yml` from the `anthropics/claude-code-action` repository and place it in `.github/workflows/`. Despite its folder name, it is a working workflow. Left unchanged, it has Claude respond whenever someone mentions `@claude` in an issue or pull request, and it authenticates with `ANTHROPIC_API_KEY`. If you stored the OAuth token in step 2, replace the `anthropic_api_key` line with this one:

```yaml
claude_code_oauth_token: ${{ secrets.CLAUDE_CODE_OAUTH_TOKEN }}
```

**Check the result.** Tag `@claude` in an issue or pull request comment to test the setup.